**Q: Does an advisor use up one of the 20 roster slots in Claude Managed Agents? What entry shape would it take?**

It takes no entry at all. In a `multiagent_20261001` block (beta), an advisor, which is a model that the agent consults mid-turn, isn't listed in `subagents.predefined_agents`. It has its own member next to `subagents` and `workflows`, written as `advisor: {"type": "enabled", "model": ...}`. The roster holds only three kinds of entry: a bare agent ID string, an agent reference `{type: "agent", id, version?}`, and `{type: "self"}`.

For an agent that should have an advisor but do all of its own work, set both `subagents` and `workflows` to `{"type": "disabled"}`. Advisor models are not available on Amazon Bedrock, where `multiagent` takes only the older `coordinator` type.